Renewal Watcher, the contract-deadline agent template in Anthropic's anthropics/claude-for-legal repository, carries a warning in its README: cancel-by dates and renewal terms pulled from contract metadata can be wrong. Metadata in the CLM (contract lifecycle management system) drifts from the executed documents. Amendments get signed and not re-ingested, effective dates vary from signature dates, and auto-renewal mechanics are sometimes mis-tagged. The README says a licensed attorney verifies a computed deadline against the signed agreement and any amendments before anyone relies on it for a termination or renewal decision.